**Stuck on an older Claude Java SDK release. Is there a switch to skip its client-side schema check for structured outputs?**

Yes: `JsonSchemaLocalValidation.NO`. The Java SDK normally validates the schema derived from your class locally, without sending a request. On an outdated SDK version, that local validation might turn down a schema that the API's remote validation accepts. If you hit such a compatibility issue, pass the option as the second argument of `outputConfig`:

```java
import com.anthropic.core.JsonSchemaLocalValidation;

// in the MessageCreateParams.builder() chain:
.outputConfig(BookList.class, JsonSchemaLocalValidation.NO)
```

`BookList` stands for your own schema class. Only the local check is disabled, and the API still validates the JSON schema when the request arrives.